**Q: Do I have to wait for Claude Design to finish before sending the next change?**

No, you don't need a finished result before prompting new changes or tasks in Claude Design. You can queue up multiple messages at once, or keep talking while Claude is still working on the previous turn. If you think of a second change while the first is in progress, you can send it then. Anthropic product designer Nate Parrott includes this as the tenth of his best practices, titled "Keep working alongside Claude," in his article of July 24, 2026.